Researching a company in Claude can call for its balance sheet, income statement or cash flow, and also for its earnings history, the ratings analysts have given it, its insider transactions and its key executives. A connector in the Claude marketplace groups all of this information under company fundamentals and makes it accessible to Claude. Twelve Data is the name of that financial market data connector.